A trial participant who stops coming to scheduled study visits, and whom the study team cannot reach even after documented attempts, needs a defined status in the protocol. The clinical-trial-protocol skill in the anthropics/healthcare GitHub repository from Anthropic calls this status lost to follow-up, abbreviated LTFU. During Step 3, which drafts the intervention and discontinuation parts of a protocol, the skill directs Claude to address it in a roughly 20-line subsection numbered 7.3 and titled "Lost to Follow-Up."